**IDs for the built-in document Skills on the Claude API? Is it `excel` and `word`?**

No, the identifiers match the file extensions. Anthropic's pre-built Agent Skills, which handle common document tasks, are referenced on the Claude API by these four `skill_id` values:

| Document type | `skill_id` |
| --- | --- |
| PowerPoint | `pptx` |
| Excel | `xlsx` |
| Word | `docx` |
| PDF | `pdf` |

To use one in a Messages API request, list its `type` and `skill_id` in `container.skills`, and include the code execution tool, whose container the Skill runs in. A request that should produce a slide deck references `pptx`, for example, while one that works on a spreadsheet references `xlsx`.